Back from two weeks of leave, Samuel, a construction project coordinator, faces a full inbox. One chain about a delayed delivery runs to forty messages, and a supplier is waiting for him to propose a meeting time. He has been flipping between old emails and his schedule to piece together a reply.

Claude for Outlook brings Claude into the inbox as a sidebar and covers each of these chores. Samuel can use it to triage his mail. For the delivery chain, Claude can turn the long exchange into a clear summary or a set of next steps. For the supplier, Claude can draft a reply with context from related threads and from his calendar.

Claude for Outlook is one of the Claude for Microsoft 365 sidebars, alongside those in Excel, PowerPoint and Word.